Developers who need a beta feature in a batch of Claude API requests often ask where the beta setting goes in PHP. The Claude PHP SDK accepts a `betas:` argument at submission, on `create()`, and also at reading time, on `resultsStream()`. Both calls are made through the beta namespace, which keeps the same names as the regular `->messages->batches` path. The path to use inserts one segment after the client: `->beta->messages->batches`.

```php
foreach ($client->beta->messages->batches->resultsStream($batch->id, betas: $betas) as $entry) {
    echo $entry->customID, "\n";
}
```

Here `$betas` is the value supplied for the argument, and `$batch` came from the beta `create()` call.